**Q: We're about to tighten permissions on some of our agent's tools. Can the Python loop that starts each tool on arrival stay as it is?**

Only for the tools that remain on `always_allow`. Consider a Claude Managed Agents (beta, header `managed-agents-2026-04-01`) handler like this one:

```python
case "agent.custom_tool_use" if event.name == "deploy":
    threading.Thread(target=deploy, args=(event.id, event.input)).start()
```

It launches the custom tool, meaning code that your own program runs, as soon as the call's event shows up, and it never looks at the call's permission outcome. A program built that way must be used only with tools set to `always_allow`. It has probably been fine so far because `always_allow` is the default for a custom tool created through the API. Once `deploy` moves off that setting, this handler is no longer suitable for it.